Hiding one specific HTML element from agents in the Zoom Cobrowse SDK takes a single attribute on that element. The Zoom plugin in Anthropic's knowledge-work-plugins repository demonstrates the technique on a `div` holding sensitive content, on a password field, and on a text field whose placeholder is "SSN". In each of the three cases the attribute is `data-cobrowse-mask`, set to `"true"`:

```html
<div data-cobrowse-mask="true">Sensitive content</div>
<input type="password" data-cobrowse-mask="true" />
<input type="text" data-cobrowse-mask="true" placeholder="SSN" />
```